**No thinking after a fallback to Claude Opus 4.8**

When a refused request is retried on Claude Opus 4.8 and the answer comes without thinking, check whether the original request specified a thinking setting. If it left the field out, the Claude SDKs' beta refusal fallback middleware lets the fallback model's own default take effect, and Claude Opus 4.8 defaults to no thinking. The remedy belongs on the request itself: set `thinking` to `{"type": "adaptive"}`.